A financial analyst at a logistics firm is asked to flag which ledger accounts deserve control testing, using balances and activity data from a spreadsheet. For SOX 404 scoping, the audit-support skill in Anthropic's finance plugin lists three quantitative factors that point to a significant account, meaning one with more than a remote likelihood of containing a material misstatement. The first is that the account balance exceeds the materiality threshold, which the skill puts at typically 3-5% of a key benchmark. The second is high transaction volume, because volume increases the risk of error. The third is that the account is subject to significant estimates or judgment. The analyst can check each account against all three, so a busy account gets attention even when its balance is below the threshold. The skill notes that auditors ultimately assess materiality in context.